A project or business name, together with a description of the desired site, is what a user supplies to begin creating a website or web app with one of the Claude marketplace's plugins. The description explains what should be built, covering points such as the goals and the structure. These are the starting inputs for Website Generator by B12, as set out in its listing on claude.com.